**Q: Results? What changed for Coinbase after it adopted Claude?**

Anthropic's case study on Coinbase, the cryptocurrency exchange, reports five outcomes. The automation rate of Coinbase's customer-facing chatbot increased. Customer service handling time went down. Search relevance in the AI-powered help center improved significantly. Coinbase also gained the ability to handle thousands of messages per hour, and to support several million users. The case study gives the first three results as directions of change and attaches no percentage to the gains in automation, handling time or search relevance.